Live API access for work on maps, places search, geocoding and routing with Amazon Location Service can come through the AWS MCP server. In the Claude plugin marketplace, the plugin that connects to this server for that purpose is the one named Amazon Location Service, which guides developers through integrating geospatial features into their applications.